**Could someone walk me through the math? I want to check my spreadsheet for image input costs on Claude.**

The formula is visual tokens per image × number of images × the model's price per input token. Visual tokens are the 28×28-pixel patches that Claude counts, after any downscaling.

A 1000x1000 px image uses 1,296 of them, so 1,000 such images use 1,296,000. On Claude Haiku 4.5, at $1 USD per million input tokens, that is about $1.30 USD. On Claude Opus 5.6, at $4 USD per million, it is about $5.18 USD.

For a larger test case, a 3840x2160 px image uses 4,784 tokens on Claude Opus 5.6, so 1,000 of them come to about $19.14 USD. These figures cover only the image input.